**Chat and Cowork unified (per role)**

The per-role Chat and Cowork unified capability grants the new unified Claude experience, which brings chat and Cowork together, to members of a custom role on Enterprise plans. An admin opens the role, goes to Capabilities (Organization settings > Roles > Capabilities), turns on Chat and Cowork unified, and assigns the role to the members who should have access. Syncing role membership through SCIM lets admins add members in waves. The organization-level setting of the same name must also be on.